**Q: Can fast mode be blocked for a whole company? Claude refuses `!fast` in Slack and mentions our organization.**

Yes. Claude Tag has two organization-level refusals for `@Claude !fast`, the command that turns on faster output at a higher cost per token, and they call for different responses.

```text
Fast mode isn't turned on for this organization. An organization owner can turn it on.
```

This one is fixable: ask an Owner to allow fast mode.

```text
Fast mode can't be changed for organizations with restricted compliance settings.
```

This reply means your organization's compliance settings don't allow fast mode, so work at standard speed. Compare the reply you received against these two to see which case applies.